**Testing a Claude Code Bash sandboxing policy**

A Claude Code Bash sandboxing policy is a set of managed settings that has the operating system limit where Claude's shell commands write and which servers they reach. Test it on one computer per platform, using the programs your teams actually run, and include programs that write to the macOS Keychain. If one of those programs fails under the policy, look up its error in the Troubleshoot Bash sandboxing guide, find the matching setting, and add that setting to your managed settings.